Halfway through planning a conference, Priya changed how much her Cowork task checks with her. Claude then asked about a venue link that she had typed herself and that it could fetch earlier.

The mode change explains it. In a Cowork task on your computer, **Skip all approvals** mode lets Claude fetch any link without asking. In **Auto** mode, an automatic check reviews each fetch and can either block it or ask you. If you leave either of these modes during a task, Claude can ask again about links it could fetch before, including links you typed.

Priya checks the address in the prompt and selects **Allow once** to continue. This describes the latest version of Claude Desktop; earlier versions and cloud tasks can differ, and it doesn't apply where an organization uses its own model provider.